**Finding the Claude plan with identity and audit controls**

An organization may want employees to reach Claude through single sign-on (SSO), with accounts synced automatically from its identity provider over SCIM. It may also want a log of user activity and admin changes, control over how long data is retained, and dedicated support. All five of these, namely SSO, SCIM, audit logs, custom retention and dedicated support, are features of Anthropic's Claude Enterprise plan.